Which identity does a back end use when the request should be charged to a customer? In Claude Platform OAuth the identity is an account in your own Claude organization that no human holds. Accounts of that kind are service accounts, and the one used for billing customers is your app's operator service account. Claude Platform OAuth is prerelease beta software, so this behavior can change.